# Decision guide: what to do with a Zoom RTMS transcript

The RTMS skill of the partner-built Zoom plugin offers `@zoom/rtms` examples that consume text from `client.onTranscriptData`. Two of them serve different needs.

**If the goal is a sentiment reading,** use the sentiment example. Its `analyzeSentiment(text)` function POSTs to `https://api.openai.com/v1/chat/completions`, authenticates with `OPENAI_API_KEY` as a Bearer token, and names the model `gpt-3.5-turbo`. The prompt is `Analyze sentiment (positive/neutral/negative): "${text}"`, and the function returns `data.choices[0].message.content`. OpenAI is not required, since a comment in the code allows any sentiment API (OpenAI, HuggingFace, etc.).

**If the goal is saved transcript files,** use the multi-format example. It produces VTT, SRT and TXT simultaneously. The code makes `recordings/${streamId}` with `fs.mkdirSync(baseDir, { recursive: true })` and appends each segment to `transcript.vtt`, `transcript.srt` and `transcript.txt`, labelled with the speaker in `metadata.userName`.

**If the question is which timed file to use,** look at three differences. The VTT file begins with the header `WEBVTT\n\n`. VTT timestamps follow HH:MM:SS.mmm, while SRT replaces the period with a comma. Each SRT cue, meaning a timed entry, is preceded by an index that begins at 1. The separator ` --> ` between start and end times is common to both.

```javascript
fs.writeFileSync(`${baseDir}/transcript.vtt`, 'WEBVTT\n\n');
let srtIndex = 1;

const vttLine = `${formatVttTimestamp(relative)} --> ${formatVttTimestamp(endTime)}\n${userName}: ${text}\n\n`;
const srtLine = `${srtIndex++}\n${formatSrtTimestamp(relative)} --> ${formatSrtTimestamp(endTime)}\n${userName}: ${text}\n\n`;
```

In this code, `relative` and `endTime` are a cue's start and end in milliseconds, and the two format functions convert them to the timestamp forms described above.